**We're rewriting a Java backend in Go. How does the per-tool override for the Claude Managed Agents built-in toolset translate?**

The per-tool type keeps its name and the wrapping changes. In Java, a `configs` entry of `agent_toolset_20260401` is built with a builder and passed to `.addConfig`:

```java
.addConfig(BetaManagedAgentsWebFetchToolConfigParams.builder()...build())
```

Go puts a pointer to the per-tool struct into the matching arm of a union struct:

```go
BetaManagedAgentsAgentToolConfigParamsUnion{OfWebFetch: &anthropic.BetaManagedAgentsWebFetchToolConfigParams{...}}
```

The `...` in each snippet stands for your settings. `OfWebFetch` is the arm for `web_fetch`. The remaining seven built-in tools use `OfBash`, `OfRead`, `OfWrite`, `OfEdit`, `OfGlob`, `OfGrep` and `OfWebSearch`, each filled with that tool's own config type.